`model_binding_mismatch` calls for no repair to the conversation history, because nothing in the history was edited. In preserved thinking on the Claude API, it means only that the model now serving the request cannot read earlier `thinking` blocks. The correct handling is to send the same `messages` array to every model in the rotation. One exception applies: when a model rejects `role: "system"` messages, the request to that model leaves them out.